To find Claude's tool calls in an Inference hooks request with `type: "tool_call"`, an AI security server should take the final message and not the first. Today there is just one, the new `assistant` message with its `text` blocks and a `tool_use` block for each listed call in production order. Prior conversation already came in the preceding prompt frame. A future protocol change may prepend earlier messages, which would break code that reads the first position. The field in question is `messages`. Inference hooks are for Claude Enterprise organizations only.